**`added_dirs` in the Claude Code statusline JSON**

`added_dirs` is an entry in the `workspace` section of the statusline JSON in Claude Code. Version 2.1.47, released February 18, 2026, added it. The entry exposes the directories that were added with the `/add-dir` command, so an external script that consumes the statusline JSON can see them. The change was linked to issue anthropics/claude-code#26096.